**Why is `model` null on some assistant messages in my Claude Compliance API local session transcript? I expected every assistant turn to name one.**

Only assistant turns whose `provenance` is null name a model. On messages from the local session messages endpoint, `model` gives the model that served the assistant turn, as reported in the `model` field of the underlying Messages API response.

It is null on user messages, and on any assistant message whose `provenance` (the field describing where a turn's content came from) is set. Client-asserted history and synthetic markers were not produced by a model during the session, so there is nothing to report. For content marked unavailable, the serving model is not known.